Letting someone see an option before picking it is the purpose of HTML previews in the Claude Agent SDK. A clarifying question from Claude ordinarily offers nothing more than text labels to choose from, whereas a preview attaches a rendered HTML fragment to the option. A working TypeScript example that pairs previews with the `AskUserQuestion` tool is the AskUserQuestion HTML previews demo, found under `ask-user-question-previews` in anthropics/claude-agent-sdk-demos.